**What order do the calls go in to open Zoom Contact Center chat in a Kotlin Android app?**

The chat pattern in the Zoom plugin's Android Contact Center examples (anthropics/knowledge-work-plugins) has five steps. Get the service from `ZoomCCInterface`, initialize it with a `ZoomCCItem`, attach a `ZoomCCChatListener`, log in, and fetch the UI:

```kotlin
val service = ZoomCCInterface.getZoomCCChatService()
service.init(
    ZoomCCItem(
        entryId = chatEntryId,
        sdkType = ZoomCCIInterfaceType.CHAT,
        serverType = CCServerType.CCServerWWW
    )
)
service.addListener(object : ZoomCCChatListener {
    override fun unreadMsgCountChanged(count: Int) {}
    override fun onClientEvent(event: ClientEvent) {}
    override fun onEngagementEnd(engagementId: String) {}
    override fun onEngagementStart(engagementId: String) {}
    override fun onLoginStatus(status: IMStatus?) {}
    override fun onError(error: Int, detail: Long, description: String) {}
})
service.login()
service.fetchUI()
```

The listener is added before `login()`, and `fetchUI()` comes last.